Back from two weeks of leave, Tomasz starts `claude` on his work laptop, where he normally signs in through his company's gateway. Instead of getting straight to work, he reads:

```text
Cloud gateway session expired — run /login to reconnect.
```

Claude Code shows this line to people who signed in through a Claude apps gateway. Either the gateway session saved on the machine has expired and couldn't be renewed, or the gateway no longer accepts it, for example because the gateway's JWT secret was replaced.

Since Tomasz saw it while starting `claude` interactively, his session has opened signed out of the gateway. The same line can also turn up in the middle of a session, when the gateway credential expires and Claude Code can't renew it.

In either case he runs `/login` inside the session and completes the sign-in in his browser.